**What if my check blows up after it already passed the event along?**

*Edge case in my Claude Code policy mod: the `plugin.register` check calls `next`, then throws. What does the fail-closed handler do then?*

It falls back to a refusal. These two lines end the `.catch` handler, after mods outside the `user` tier have been passed on:

```javascript
if (e.provides && !next.called) return next({ ...e, provides: { ...e.provides, modules: [] } })
return { refuse: 'Acme policy check failed, so this mod was not loaded' }
```

`next.called` shows whether the check had already invoked `next`. If it had, the first condition is false, so the handler returns `{ refuse }` with your reason text. On Claude Code v2.1.326 or later, that refusal keeps out the entire plugin, including its MCP servers and the hooks in its `hooks/hooks.json`. A check that exceeds its time limit is a separate case, and you shouldn't rely on the handler for it.